Environments in Claude Managed Agents (beta), the reusable sandbox configurations that sessions reference by ID, are not versioned. A developer who updates an environment frequently should keep a separate record of the changes. That record is how to tell which configuration each session used, for example which `allowed_hosts` list was in effect when the session ran.